`ThinkingConfigAdaptive` is the Claude API Java SDK class for adaptive thinking, a mode in which Claude chooses on each request whether reasoning is needed and how much of it to do. Anthropic recommends this mode for Claude 4.6+ models. That group covers Fable and Mythos 5, 5.1 and 5.2, Opus 4.6 and later, and Sonnet 4.6 and later. Models older than 4.6 are configured differently, with an explicit token budget.

```java
.thinking(ThinkingConfigAdaptive.builder().build())
```